The feature being built determines which code execution tool class a Java developer reaches for on the Claude API. Programmatic tool calling is written with `CodeExecutionTool20260120`. A request that uses Agent Skills combines `ContainerParams` and `SkillParams` with a differently dated class, `CodeExecutionTool20260521`. Neither feature requires the beta endpoint of the Anthropic Java SDK, so `client.messages()` handles both kinds of request.